**Q: Sana from Workday connector for Claude: which legal terms govern it?**

Two agreements apply. Use of the Sana from Workday connector is subject to the customer's Universal Main Subscription Agreement, abbreviated UMSA, and to the End-User License Agreement. The Claude marketplace listing for the plugin gives the End-User License Agreement's address as https://www.workday.com/en-us/legal/end-user-agreement.html. Sana from Workday is the plugin that connects Claude to Sana and brings Workday agents, data and actions into Claude. Alongside those terms, the listing notes that available capabilities depend on an organization's entitlements and configuration.